Error codes from Enterprise Frontier Safeguards (EFS) have a documented place to be looked up, and so do changes that EFS won't accept and controls that don't appear. If your company offers Claude to its customers, all three are handled in one guide written for platforms like yours, titled "Troubleshooting". EFS is a beta feature available under your agreement with Anthropic, and this guide sits alongside "Set up your organization" among the EFS platform guides.